For analyzing competitors, the Product Management plugin offers a command that creates competitive analysis briefs. The plugin appears in the Claude marketplace on claude.com, and its listing describes it as a way to "stay ahead of the competitive landscape." When a product manager wants one of these briefs from the plugin, the command to use is `/competitive-brief`.